Secret rotation for a Claude Managed Agents webhook endpoint is supported in the Console at **Manage -> Webhooks**, the same page on which the endpoint was registered. The secret in question is the `whsec_`-prefixed signing secret behind the HMAC signature on each delivery. On your server, the beta SDK method `client.beta.webhooks.unwrap()` reads that secret from the `ANTHROPIC_WEBHOOK_SIGNING_KEY` environment variable.